Aisha, an architect for a hotel chain, noticed her team's coding agent wiring the website directly to an ageing reservations system that struggles under load. Nothing in the repo said this was off limits.

Such boundaries go in CLAUDE.md, which Claude reads at the start of every Claude Code session. The example in Claude Academy's AI-native SDLC playbook covers an insurer's customer portal, where claims-core is the older internal system holding the claims:

```markdown
## Conventions
- claims-api is Python 3.12 and FastAPI. portal is TypeScript and React.
- Every endpoint needs a test in claims-api/tests.
- Dates cross the API as ISO 8601, never as formatted text.
## Architecture
- portal/ is the customer site, claims-api/ is its backend, and
  intent/ holds the intent.md, spec.md and plan.md for each change.
- Only claims-api talks to claims-core. The portal never calls it.
- claims-core allows 50 requests a second. Cache reads; never poll it.
```

These bullets record languages, frameworks, rules, directory contents, permitted callers and a rate limit. Aisha can describe her reservations system the same way.